**Archive exists for vaults. Does it exist per credential, or only delete?**

Both exist at the credential level in the Claude Managed Agents API. A credential is a single secret within a vault, and it has one endpoint for deleting and a separate one for archiving:

```
DELETE /v1/vaults/{vault_id}/credentials/{credential_id}            DeleteCredential
POST   /v1/vaults/{vault_id}/credentials/{credential_id}/archive    ArchiveCredential
```

The pattern matches the vault-level pair: `DELETE` on the resource's path, and `POST` on that path plus `/archive`. In the Python and TypeScript SDKs, call `client.beta.vaults.credentials.delete` or `client.beta.vaults.credentials.archive`. Managed Agents is in beta, so hand-written HTTP requests send `anthropic-beta: managed-agents-2026-04-01` together with `anthropic-version` and an API key.